**Can several MCP servers share one Keycloak realm for Managed Agents grants?**

*I've always put related services in one realm and separated them by client. I assume that's fine for three MCP servers used by our self-hosted Claude Managed Agents deployment?*

That pattern isn't safe here. Keycloak doesn't check the `resource` in a workload authorization grant, the grant that a self-hosted Claude Managed Agents deployment signs, so the realm boundary takes the place of that check. In a shared realm, one MCP server can get a token that another accepts.

Create each realm for only one deployment's agents and one MCP server with one tenant. Your three MCP servers need three realms, with the realm setup done once for each. A second deployment would also need its own realm.